**Briefing for investigators: what the Claude for Healthcare fraud-detection skill delivers**

**Purpose.** The fraud-detection skill is a payer-facing tool for fraud, waste and abuse (FWA) detection in Anthropic's experimental Claude for Healthcare plugin, published in the GitHub repository anthropics/healthcare. It takes a claims dump and returns investigator-ready referral packets.

**Status of the output.** Nothing the skill produces is a determination of fraud. Outputs describe "indicators consistent with [scheme]" and are rendered only for review by a special investigations unit (SIU). The skill sweeps claims retrospectively to generate SIU leads; it is neither a real-time edit engine nor a pre-pay claims editor. Each item is an indicator that a human must investigate.

**Where to start.** A run creates the directory `~/.claude/data/healthcare/fraud-detection/out/run-<timestamp>/`. Its `index.html` is a ranked, sortable dashboard that lists every flagged provider with exposure dollars, scheme mix, finding count and top adjudication outcomes, and it links into the packets.

**What a packet holds.** Each flagged provider gets `packet-<npi>.html` and an `.xlsx` file with:

- exposure dollars and a scheme narrative;
- the exact reference row (NCCI coding edit, PFS fee schedule, LEIE exclusion list or LCD coverage policy) that triggered each finding;
- the implicated claim lines;
- the reasoning of the adjudicator, the model step that judges gray-area findings;
- a verbatim policy excerpt from MLN1783722, the NCCI Policy Manual, or the governing LCD or state-manual paragraph.

**Audit trail.** Three stage snapshots, `referrals.json`, `adjudicated.json` and `synthesized.json`, sit in the same directory and together form the full audit trail of the run.